**Q: Why don't my project usage rows show a user or group? And once they do, can I key my table on the group's name?**

Those fields depend on how you grouped. In responses from the Claude API's Get Chat Project Usage endpoint (`GET /v1/organizations/analytics/apps/chat/projects`, Claude Enterprise, `read:analytics` scope), `user_id` appears only if the request used `group_by[]=user_id`, and `rbac_group_id` only if it used `group_by[]=rbac_group_id`.

Key on the ID, not the name. `rbac_group_name` is the RBAC group's display name, supplied next to the ID when it can be resolved. It comes back null for a deleted group or when the name could not be looked up. The tagged `rbac_group_id` (`rbac_group_...`) is the stable key.